**`claudeCode.lockEditorGroups`** is a setting that the Claude Code VS Code extension added in version 2.1.274 to stop Claude from locking the editor groups it opens in. That release also added continuation of the step a window reload interrupted, labeled in the chat and turned off with the "Claude Code: Continue After Reload" setting. The Customize menu gained two entries: Memory, which shows the auto-memory toggles, the saved memories and the memory folders, and Instructions, which edits the CLAUDE.md files.